**Worked example: three verdicts from is-this-a-problem**

The is-this-a-problem skill, part of the product-legal plugin in Anthropic's claude-for-legal repository, answers a product manager's Slack direct message with a verdict (✅ Fine, ⚠️ Needs a look or 🛑 Hold) and one sentence giving the call and why. Three of its sample replies show the template filled in.

*Adding an analytics event.* A ✅ verdict needs nothing beyond the call and its reason:

```
✅ Fine — adding an analytics event is an FYI here as long as it's covered by
the existing privacy policy categories. This one is.
```

*Collecting new data.* With ⚠️, the template adds what the look involves and how long it takes. Here the look is a PIA (privacy impact assessment):

```
⚠️ Needs a PIA — new data collection for [category]. Usually takes a day.
Want me to kick it off?
```

*Training on customer data.* For 🛑, the template adds who to talk to and when. The sample halts things until the customer agreement's data-use terms are pulled:

```
🛑 Hold — "train on customer data" triggers a bunch of things. What did the
customer agreement say about data use? Let's pull it before anyone promises
this to the customer.
```

After the triage, the skill instructs Claude to finish with the next-steps decision tree, a list of options defined under `## Outputs` in the plugin's CLAUDE.md. The tree has five default branches: draft the X, escalate, get more facts, watch and wait, and something else. These are "a starting point, not a lock-in," so Claude is told to tailor them to what the triage just produced. After the 🛑 reply above, for instance, "get more facts" could become pulling the customer agreement. The choice among the branches belongs to the lawyer.